A developer building a recipe assistant sends the same long block of instructions with every request and wants to reuse it instead of treating it as new each time. She finds prices for that on Claude's pricing page and asks what time span they assume. The feature is prompt caching, and Anthropic notes: "Prompt caching pricing reflects 5-minute TTL." TTL stands for time to live, the period that a cached item lasts.

The caching prices she sees on the page are therefore the 5-minute prices. Her users sometimes pause much longer than five minutes between questions, so she doesn't apply those figures to a longer cache. Anthropic describes extended prompt caching separately, and the pricing page points to it with the line "Learn about extended prompt caching." She reads that material before estimating costs for a longer duration.